The roadmap-update skill in Anthropic's product-management plugin lists six common triggers for changing a product roadmap. They are a new strategic priority from leadership, customer feedback or research that changes priorities, a technical discovery that changes estimates, a dependency slip from another team, a resource change, and a competitive move that requires a response. A resource change means that the team grows or shrinks, or that a key person leaves.